**Q: I have three AWS values: an access key ID, a secret key and a session token. The first two go in curl's `--user`. Where does the third go when I update a telemetry destination on Claude Platform on AWS?**

It travels in a request header named `x-amz-security-token`:

```bash
-H "x-amz-security-token: $AWS_SESSION_TOKEN"
```

So for POST `/v1/organizations/telemetry_destinations/{destination_id}` on Claude Platform on AWS, the three credentials are split across two places. The access key ID and secret access key go to `--user "$AWS_ACCESS_KEY_ID:$AWS_SECRET_ACCESS_KEY"`, which curl uses with `--aws-sigv4 "aws:amz:$AWS_REGION:aws-external-anthropic"` to sign the request. The session token is passed on its own in that header. Keep the double quotes around the header so that your shell expands `$AWS_SESSION_TOKEN` to its value.